A page holding 60 messages when the default of 100 was in effect can still be followed by more. The Compliance API cuts a transcript page short once the response hits its size limit, so a loop that exits on a short page may lose the rest of a remote (cloud) session. The same is true at the largest `limit`, 1,000. Claude Enterprise exporters can reuse the `page`/`next_page` logic written for the remote session list endpoint, where the signal to stop is this value:

```json
"next_page": null
```